Code on an Azure VM or VM Scale Set needs its managed identity's Entra token before it can obtain Claude API access through federation. It gets the token by sending a request with the header `Metadata: true` and `api-version=2018-02-01` to `http://169.254.169.254/metadata/identity/oauth2/token`. That address belongs to the Azure Instance Metadata Service, known as IMDS, which serves tokens after an identity is attached to the resource.